**Q: Before I write any code, could someone sketch the life cycle of a Claude batch in Python? I'd like to know how many moving parts I'm signing up for.**

There are three, all under `client.messages.batches` in the Anthropic Python SDK. The Message Batches API works asynchronously, so submitting, waiting and reading are separate calls:

1. **Submit.** `client.messages.batches.create(requests=[...])` sends the list of requests and returns a batch object with an `id`.
2. **Poll.** `client.messages.batches.retrieve(batch_id)` fetches the batch's current state. Repeat it until `processing_status` is `"ended"`.
3. **Read.** `client.messages.batches.results(batch_id)` yields one outcome per request.

Here `client` is `anthropic.Anthropic()` and `batch_id` is the `id` from step 1. The second step is usually over within 1 hour and can last up to 24 hours.